Nine groups make up the overview that a user sees before editing a privacy practice profile in Anthropic's claude-for-legal privacy plugin. They are Company / who you are, Risk posture, People, DPA playbook (data processing agreements), Privacy policy commitments, PIA house style (privacy impact assessments), DSAR process (data subject access requests), Workflow and Integrations, each with its current value summed up in one line. The user is then invited to choose a section or put the change in their own words. Claude is told to present this customizable map by the `/privacy-legal:customize` skill.